How much reasoning a cause destroys is the second sort key, not the first, when planning fixes for invalidated `thinking` blocks on Claude Mythos 5.1 or another preserved-thinking model in the Claude API. It settles the order between, for example, a tool set changed mid-conversation and a per-turn reminder injected then stripped, which are both tier 2. The first key attaches to the cause and never to one conversation: it is the severity tier.